**How data-consolidate discovers files**

The `data-consolidate` skill in Anthropic's Claude for Manufacturing plugin joins a plant's scheduled file exports and connector data into one working dataset. Its workflow opens with Step 1, Discover, which establishes what the export folder holds before anything is loaded.

The skill usually does not need to ask where the folder is. The plugin's `onboarding` skill owns the folder path, the file inventory and the refresh cadence, and `data-consolidate` reads them from the `## Plant context` block. When no profile exists, it asks for the path a single time, keeps it for the rest of the run, and offers `onboarding` so that the next run can skip the question.

Claude is then instructed to identify each file by its name pattern and its header signature, meaning the set of columns that marks a file's type, and to tell the user what each file was identified as. A file that cannot be identified is named and set aside, "not silently skipped and not hopefully parsed."

Two file types are singled out. A routing has part, operation sequence, work center, and a setup and run standard. An operation-actuals file has a production work order, an operation, and the hours booked against it. Their signatures are kept in `reference/join-keys.md` under *Routings and operation actuals*. If a file resembles either type but lacks a signature column, the skill reports it by name as unrecognized and does not fill the gap in order to load it.

Volume has its own rule. A folder that has collected months of daily files is not read in full. The user is offered either the latest drop or a named date range, and the skill states which of the two was used.